Before deploying anything, an architect at a bike-sharing operator sketches next year's maintenance calendar. Dispatchers will ask Claude about dock availability through an internal MCP server, and two clusters will carry the traffic so that one can stop without ending service. One calendar entry reads "swap the certificate authority," and he wants to be sure the swap will still be possible.

The answer depends on how the clusters join the Claude Enterprise MCP tunnel. A tunnel holds no more than two certificate authorities (CAs), and each install of the tunnel stack that uses a setup token contributes one. Two such installs would use up the allowance.

He should instead share the company's own CA between the clusters, which keeps room for a CA replacement. During that replacement, timing matters: revoking a CA makes requests fail immediately on any install still using it, until an Owner adds it again or it is replaced.